`lib/managed-agents/reducer.ts` is the single pure function that joins the two products in the assistant-ui × Claude Managed Agents quickstart. It maps Managed Agents session events to assistant-ui messages and knows nothing about React or fetch. Any rendering question is therefore answered by finding which branch of `applyEvent` handled which event. The unit test, run with `npm test`, folds the golden turn from the wire protocol through the reducer. The quickstart's setup guide advises changing that test first whenever the mapping changes.